For headless document automation in .NET, the Claude marketplace has a plugin that packages skills for the DevExpress Office File API. Those skills deal with work such as handling PDF files, generating barcodes, exporting Excel files and editing PowerPoint presentations from code. The plugin's name in the marketplace is DevExpress Office & PDF File API.